**Code Review: Onboarding Steps for the CMS Coverage Plugin in Claude Code**

A billing team drafted these Claude Code steps for new medical coders. The CMS Coverage integration gives Claude access to Medicare Part B policies from the Centers for Medicare & Medicaid Services (CMS).

*Submitted draft:*

```
/plugin install cms-coverage@healthcare
/mcp
```

**Comment 1: the marketplace step is missing.** The `anthropics/healthcare` marketplace is added before the plugin is installed.

**Comment 2: there is no restart.** Claude Code should be restarted after the install. The `/mcp` check, which verifies that the server is connected, comes after that.

*Revised steps:*

```
/plugin marketplace add anthropics/healthcare
/plugin install cms-coverage@healthcare
```

Restart Claude Code, then run:

```
/mcp
```

**Comment 3: add the license notice.** The integration retrieves billing codes, policy documents, medical necessity criteria, contractor information and revision histories from CMS's official repository through the CMS Coverage API v1. That data may fall under third-party license agreements, and each person who connects agrees to abide by the applicable ones.

**Comment 4: tell coders what they get.** Coders and billers can find billing articles listing CPT/HCPCS codes, ICD-10 diagnosis codes, modifiers and documentation requirements, which helps them submit clean claims and avoid denials. The local coverage tools are the relevant group. `search_articles` supplies the billing and coding guidance, `search_lcds` finds Local Coverage Determinations (LCDs, regional policies by Medicare Administrative Contractors), and `search_proposed_lcds` shows pending changes.

**Comment 5: include a first prompt.** This one works as a starting point:

> What modifiers are required for billing wheelchair accessories in Texas?